**Cleaning up orphaned teammate panes safely**

Removing leftover teammate panes carries one risk in experimental Claude Code agent teams: killing a team whose lead session is still alive. Guard against it with these commands, in order:

```bash
ls "${TMUX_TMPDIR:-/tmp}/tmux-$(id -u)/"
ps -p <lead-pid>
tmux -L claude-swarm-<lead-pid> kill-session -t claude-swarm
```

The first reveals socket names, whose number after `claude-swarm-` is `<lead-pid>`. The second tells you whether that lead still runs: leave the socket alone if a process appears, and proceed when only the header prints. The third ends the tmux session named `claude-swarm`; seeing `no server running` there shows it was already gone.